Tool loops that flag errors with `is_error: true` and send successful results with no flag at all are already expressing two end states on the Claude Messages API. The flagged result says that the call ended with an error, and the unflagged one says that the call ended. Async tools, the feature for answering slow custom tool calls later, name these states in the `status` field of `tool_result`: `"failed"` for the first and `"completed"` for the second. When switching a block to `status`, remove `is_error` from it, `is_error: false` included, because one block can't carry both fields.